A teammate reading the two lines below might wonder where the credentials are, since the code holds none.

```python
import anthropic
client = anthropic.Anthropic()
```

The Anthropic Python SDK looks to the environment for them. This Claude API client authenticates with the `ANTHROPIC_API_KEY` environment variable, the `ANTHROPIC_AUTH_TOKEN` environment variable, or a profile produced by running `ant auth login`.